`agents.archive` (`client.beta.agents.archive` in Python and TypeScript, `client.Beta.Agents.Archive` in Go) retires an agent in Managed Agents (beta), and the action cannot be reversed. The agent becomes read-only and new sessions can no longer reference it, although existing sessions continue. No unarchive operation exists, and agents have no `delete` method to use instead. Session Threads share the same method set in this respect: they offer `archive` and lack `delete`.